**New secret is deployed: safe to remove the previous one?**

**Q:** I pasted our new Claude Admin API key into the secrets manager and redeployed the reporting service. The deploy went green, so the old key can go now, right?

**A:** Not on the deploy status alone. Before deleting an old Admin API key, whether it's a Console Admin API key or an Enterprise Admin API key, your program should be switched to the new key and you should have checked that its calls succeed.

Run the service's real requests with the new credential, sent as `Authorization: Bearer <credential>` or in the `x-api-key` header. A `403 Forbidden` response can mean the new key lacks a scope that the endpoint needs, and that error message names the accepted scopes. Delete the old key once the calls go through.